The trace store of a radio station's song-request bot is filling up far faster than planned. The app marks most listener requests as not worth recording, but the music-catalog tool server follows a simple rule: if a trace identifier came in, record everything.

That rule misreads how the Claude API passes OpenTelemetry trace context to MCP (Model Context Protocol) servers. When the sampled flag in the app's W3C `traceparent` header is off, the API emits no span (record of an operation) for that request. It still sends a `traceparent` to the MCP server in `params._meta` of requests such as `tools/call`, and it keeps the flag as it is.

The catalog server should therefore look at the sampled flag inside the value to tell whether to record its own spans. This holds for servers connected with the Messages API's MCP connector or the Managed Agents MCP connector.